Waiting does most of the cleanup when a Claude Platform organization retires an Amazon S3 bucket from customer-owned storage in the Enterprise Frontier Safeguards (EFS) beta. Once the retention period has ended for the final data sent to the bucket, most stored objects leave by themselves within a few days. Hurrying this along by deleting earlier destroys data, and Anthropic won't alert you. The wait is over, and the storage destination can be deleted, when `slab/` and `media/` are empty in two places: the bucket's top level and under `safeguards-data/`.